# The numbers in a Docker Compose MCP tunnel, and which ones you change

The reference Docker Compose deployment of a Claude Enterprise MCP tunnel runs a proxy (`mcp-proxy`), which routes to your MCP servers, and a tunnel client, which uses the tunnel's connect token. These are the figures that an operator meets.

**8080.** The proxy's `config/mcp-proxy.yaml` sets `listen_addr: ":8080"`. The client's `config/tunnel-client.yaml` targets that port with `proxy.url: http://mcp-proxy:8080`, paired with `allow_non_loopback: true`.

**30s and 60s.** The proxy has `shutdown_timeout: 30s`, and the client has `drain_timeout: 60s`. The Compose file gives each service a longer `stop_grace_period`: 35s for the proxy and 70s for the client.

**644.** After writing both files, run `chmod 644 config/*.yaml`.

**10.0.0.0/8.** This range appears under `upstream.allowed_ips` in the proxy config, and it is the figure to tailor. The list protects against server-side request forgery, so replace the sample with the narrowest ranges that still cover the servers that you route to.

**1825 and 90.** If you pick the "Your own CA" certificate option, the certificate authority that you create lasts 1825 days, which is 5 years. Replace it more than 90 days before it expires.

The non-numeric settings in the reference files are `log_level: info`, the TLS paths `/data/tls.crt` and `/data/tls.key`, and `relay.token_file: /etc/tunnel-client/connect-token`. The proxy config also has `local_tunnel_client: true`, under which the proxy refuses unknown keys in that file. The client's `relay.tunnel_id: ${TUNNEL_ID}` is left as written and isn't replaced by your ID.